**One page in our workflow embeds a remote-desktop viewer, and another has a virtualized list that barely shows up in the accessibility tree. How would Claude work those?**

Visually, by coordinate. Embedded remote-desktop and video surfaces, heavily virtualized lists, canvas-rendered interfaces, and elements inside cross-origin iframes often have no useful accessibility node, which leaves no element reference to target. With the Claude API's browser use tool (`browser_toolset_20260801`), supported models such as `claude-sonnet-5-6` look at such content through `screenshot` and `zoom`, then click with a target like `{"type": "coordinate", "x": 530, "y": 410}`.

Your executor carries one extra job here. The coordinate is a viewport position, and your code has to resolve which frame it lands in before performing the click.